**Where vulnerability reports about Claude Code go**

Someone who finds a security weakness in Claude Code needs to know which channel Anthropic uses to receive the report. The answer follows from how the company organizes its security work: Anthropic's security program is run through HackerOne. A Claude Code vulnerability therefore gets reported there, by means of the submission form that Anthropic provides on HackerOne.